Legacy systems can have regulatory compliance patterns built into them, and Anthropic says those patterns are maintained while teams find and patch vulnerabilities during modernization. The tool Anthropic says teams use for this is Claude Code. On Anthropic's code modernization page, the use appears under the name "security and compliance updates," one of the ways teams eliminate technical debt faster.